**Q: `org:admin`-only federation token, Anthropic Terraform provider, organization webhooks not working. Fix by pinning the default workspace?**

Pinning isn't available. A federation token whose only scope is `org:admin` is organization-level, so its provider block can't set `workspace_id`.

The token is still tied to a workspace, unlike a login with only that scope. To manage organization webhooks, that tied workspace must be your organization's default workspace. It comes from the federation side: the federation rule's workspace, or, when the rule covers more than one workspace or all of them, the `workspace_id` setting in the profile file. Check those two places and make sure they lead to the default workspace.